**Why a plain AD FS identifier fails to match in Claude Desktop on 3P**

An AD FS relying-party trust identified only by a plain name or GUID will not match during access-token gateway sign-in from Claude Desktop on third-party (3P). The cause is that a value lacking a scheme goes out as `https://<value>`. Give the trust an identifier beginning with `https://` or `urn:`, then enter that identifier as `resource` in `inferenceGatewayOidc`, the deprecated identity provider object that still functions.